A travel-planning app built on Claude runs several lookups per question, and its designers want one line of status between calls rather than Claude's reasoning. Showing interleaved thinking, the thinking Claude does after a tool result, would not match that goal, because it is reasoning. For a user-facing status line with no reasoning on screen, the Claude Platform feature to use is progress updates.